**A conversation about fixing an app that Anthropic is already reviewing**

Tomás had submitted his team's Linked billing app the day before. Linked billing is the Claude Platform OAuth beta feature through which customers link their organizations to an app and pay for the requests it bills to them. The status in the Claude Console read **In review**.

"There's a typo in the app's name," he told Wen. "Do I have to wait?"

"No. Correct it on the **Appearance** tab and click **Save changes**. You won't be asked to confirm, and the status stays put. Anthropic reviews the edited app in place of what you sent. Editing works with no confirmation in **Testing** and **Not approved** too, and for a live app whose earlier change is under review."

"The logo is also outdated."

"Have the final file ready. In those three statuses, uploading or removing a logo saves it on the spot. The dialog box with **Send to review**, where canceling keeps the old logo, belongs to live apps."

Tomás then added a redirect URI on a domain bought that morning, and the Console refused it. "It took unproven domains last week," he said.

"Last week the app was in testing, when domains are checked only at publishing. During review, the homepage and every redirect URI that isn't local must already be on domains your organization has proven. You get no prompt to prove a new one, so that URI waits for the review to end."

"Can QA carry on meanwhile?"

"Yes. Test users keep their connections, and you can add or remove people now and after a **Not approved** result. Removing someone ends every connection they approved. Approval leaves connections intact but hides the **Test users** list."